`agents/daily-brief/deployment.md` is the deployment file of the daily-brief quickstart in the anthropics/claude-quickstarts GitHub repository. The quickstart runs on Claude Managed Agents as a scheduled deployment, and this file defines which agent runs, where, when, with which memory and under which spending cap. Those settings are written as YAML frontmatter, the block between two `---` lines at the top of the file. The body below the frontmatter is the first message of every run. An excerpt shows both parts:

```markdown
---
name: Daily brief
agent: ./agent.md
environment_id: ./environment.yaml
---

Write today's brief.
```